A bootcamp student's first Zoom integration prints only "request failed" to the console. He wants his logs to say what actually went wrong.

The detail is in the response body. When a Zoom REST API call fails, Zoom returns a JSON error object with two fields: a numeric `code` and a text `message`. The common-errors reference in the partner-built Zoom plugin, from Anthropic's knowledge-work-plugins repository, shows this example:

```json
{
  "code": 300,
  "message": "Request Body should be a valid JSON object."
}
```

The `code` is Zoom's own error number and is separate from the HTTP status. In JavaScript, the student reads the body with `const error = await response.json();` and can then log `error.code` and the message next to `response.status`. In this example, the message points to the request body, and the reference's solution for code `300` with HTTP 400 is to check the request body structure.